**`is mounted in the worktree` and `has something mounted at`**

These two fragments appear in Claude Code errors about worktrees. Both point to the same obstacle: a disk or a folder is mounted somewhere inside the worktree. The fix is also shared. Unmount the disk or folder that sits inside the worktree, and then repeat the action that produced the error.